**Q: I work in auto insurance and was curious what pricing formula Anthropic put in the Claude support bot example. Is it something I could reuse?**

There is no formula to reuse. In Anthropic's customer support agent guide, the Python `get_quote` function is a stub, meaning a stand-in for real logic:

```python
import time

def get_quote(make, model, year, mileage, driver_age):
    """Returns the premium per month in USD"""
    time.sleep(1)
    return 100
```

It accepts five arguments and uses none of them. The `time.sleep(1)` call simulates a one-second delay, and the function then returns a fixed 100, which stands for the monthly premium in USD. To give customers real prices, replace the body with code that gets the quote from an HTTP endpoint or a database.